To stop dangerous `rm -rf` shell commands from running, the hookify plugin provides a ready-made example. The plugin, which turns markdown files into custom hooks, lives in the anthropics/claude-plugins-official repository on GitHub. Among its examples is `plugins/hookify/examples/dangerous-rm.local.md`, a rule file whose action is to block such commands, and the rule it defines is named `block-dangerous-rm`.